Sam set up Claude Code against a fresh Google Cloud project, left the model choice alone, and found that requests kept failing. He had expected the tool to move to some other model without his help.

On Google Cloud's Agent Platform (formerly Vertex AI), missing quota is treated differently from a missing model. When nothing is pinned and the default model isn't available, Claude Code uses an earlier version for the session. When nothing is pinned and the project has no quota for the default model, requests can fail until Sam acts. He can raise the quota, or he can pin a model version, meaning that he sets an `ANTHROPIC_DEFAULT_*_MODEL` variable to a specific Agent Platform model ID:

```bash
export ANTHROPIC_DEFAULT_OPUS_MODEL='claude-opus-4-8'
```